A ski resort's snow-report agent was prototyped with Anthropic's SDK, and now it has to be started from a low-code workflow tool that only sends plain web requests. The developer copying the calls over cannot find, in her prototype, anything marking them as beta.

She never wrote it because the SDK did. Claude Managed Agents is in beta and requires the beta header value `managed-agents-2026-04-01`. Both the SDK and the `ant` CLI set it automatically. Raw HTTP requests must send it themselves, on each request to a Managed Agents endpoint:

```http
anthropic-beta: managed-agents-2026-04-01
```

She adds that line to every step of the workflow that calls Managed Agents. One exception overrides the default: when the documentation page for the specific Managed Agents feature she is calling gives other header instructions, those are the ones to follow.